**Enabling screen reader mode for all Claude Code sessions in a terminal**

A user who starts several Claude Code sessions in one terminal and wants plain, sequential output in each of them can skip passing `--ax-screen-reader` at every launch. An environment variable covers every session in that terminal, provided Claude Code is at version 2.1.181 or newer. The variable that switches on screen reader mode this way, with its value, is:

```
CLAUDE_AX_SCREEN_READER=1
```